Sales reps at a small insurance brokerage keep switching between a separate calling window and their customer database, and half of them forget to write down how a call went. Tomás, who maintains the brokerage's CRM, wants the dialer to sit right next to the client's record.

The Zoom Phone scenarios in the partner-built Zoom plugin for Claude describe this as the Smart Embed CRM softphone pattern. Zoom Phone Smart Embed goes into a sidebar of the CRM, where reps both place outgoing calls and receive incoming ones. After the call, its outcome is logged back into the CRM record. That covers both of Tomás's complaints: the phone lives inside the tool the reps already use, and the result of each conversation ends up attached to the client it concerns. The plugin is in Anthropic's knowledge-work-plugins repository on GitHub.